**An inventory script with one gap: read-only Claude Tag credentials**

*Our nightly job lists the paths for every credential in our Claude Tag Bundles. Is there any kind it can't cover? I figured the Activity Feed could fill in the rest.*

It can't cover read-only credentials, and the feed won't close that gap. Their paths are shown only in claude.ai, so reading such a credential with the Claude Tag API (beta, Claude Enterprise organizations only) doesn't reveal them. The Activity Feed's rule events, `ccr_agent_proxy_rule_created` and `ccr_agent_proxy_rule_updated`, don't help either, because no rule event holds the text of a path prefix or path pattern. For other credentials, a read gives the current path text. For read-only ones, plan on someone opening claude.ai to look.